The **Test users** list becomes relevant again for a live Linked billing app (Claude Platform OAuth, beta) while a change to the app awaits Anthropic's approval. During that time, a customer who unlinks can link again only through someone on the list. Customers who linked earlier and don't unlink stay linked, and the requests that you bill to them continue to work. If a monthly spend cap is changed before approval, the rules for caps while testing govern that change.